**Worked example: joining three clips with Video Merger**

Suppose a user has three clips in their MegaScenes library, an introduction, a demonstration and a closing shot, and wants them as one video. Video Merger, a plugin in the Claude marketplace, is described in its listing as handling this kind of request. The example follows the abilities that the listing states.

1. **Finding the clips.** Video Merger can list the videos in a MegaScenes library, so the user can have it show what is there and pick out the three clips. The plugin joins videos that are already in the library, and all three meet that condition.
2. **Checking the count.** One merge accepts 2 to 10 videos. Three clips fall inside that range, while a single clip or a set of eleven would fall outside it.
3. **Setting the order.** The user chooses the sequence, which here is introduction, demonstration, closing shot.
4. **Deciding on trims.** Each video can optionally be trimmed. This user trims the demonstration and leaves the other two clips whole.
5. **Collecting the result.** The plugin joins the three clips into one MP4, saves it back to the same MegaScenes library and provides a download link.

A user who also wants to see their account and credit balance can get that information from Video Merger, which shows both in addition to merging and listing videos.